The webinar "Claude in Microsoft Foundry: Tool Integrations in Practice," about tool integrations for Claude in Microsoft Foundry hosted on Azure, had one listing on claude.com that was a pre-recorded event. That listing was a rebroadcast of the session held on 3 September. Although the presentation itself was recorded in advance, the listing said Anthropic team members would be in the chat live to answer questions.